A staging sign-in that points at the wrong workspace can be found, examined and corrected from the terminal with the Claude Platform `ant` CLI, which stores each sign-in under a named profile. Finding it takes `ant profile list`. Examining it, if its name is `other-ws`, takes `ant profile get --profile other-ws`. The correction is `ant profile set workspace_id wrkspc_01... --profile other-ws`. All three belong to the `ant profile` group. One step remains after the correction: the old token is not rebound, and a new `ant auth login` under that profile issues one for the right workspace.